"Does this Claude model accept the code execution tool?" and "Can code call my request's other tools?" are separate questions, and the Claude Models API answers them in separate places. For the first, read the nested field that arrived on October 6, 2026; for the second, read the top-level field:

```
capabilities.server_tools.code_execution   # accepts the code execution tool
capabilities.code_execution                # code can call the request's other tools
```

Checking the top-level field for tool acceptance reads the wrong value.